**The two edges of the supplier loop in Claude for Manufacturing**

Claude for Manufacturing is a plugin in the anthropics/claude-plugins-official repository, described in its README as a reference implementation that is not actively maintained. Its `supplier-quote-request` skill runs the supplier loop once the package has been released. The loop consists of one email per supplier, chases, restatement requests, a comparison and a recommendation. The plugin's shared `approval-gates.md` file, which every skill with a gate follows, identifies two edges that matter here: the send gate and the selection record.

The send gate governs outgoing mail. A package cover, a chase, a restatement request and an award or regret note are all treated alike: each is a draft, and the buyer sends it from their own mailbox. When the buyer says yes, the approval reaches the drafts that were shown and the suppliers those drafts were addressed to. A supplier added afterwards falls outside it, and so does a chase that nobody has drafted yet.

The selection record governs the choice of supplier. The skill recommends and the buyer selects. A selection is recorded only under three conditions: the buyer states it after the comparison was on screen, names a supplier that appears on the comparison, and gives a name to record it under.

Once made, the record holds who decided and when, the bids that were on screen, the suppliers who had not responded, and whether the choice followed the recommendation. If the buyer decides against the recommendation, that decision is recorded without argument. The shape of the record is set out in `contracts/supplier-bid.md`.